**Q: Signed the Anthropic Terraform CLA, later learned something I vouched for isn't accurate. What now?**

Tell Anthropic, PBC. In section 8 (Notification) of the Anthropic Terraform project's Individual Contributor License Agreement (CLA) v2.2, you agree to notify the company of any facts or circumstances you become aware of that would make your representations inaccurate "in any respect." Representations are the statements you make in the agreement. Section 4, for example, has you represent that you are legally entitled to grant the license, and section 5 has you represent that each Contribution you submit is your original creation. If you find out that one of these statements is inaccurate, section 8 calls for notifying Anthropic, PBC.